**What are the Python signatures for working on a single service account inside a workspace? I keep getting the argument order wrong.**

In the Anthropic Python SDK, put the service account ID first and always name `workspace_id`, because it is keyword-only. The three methods on `client.organization.workspaces.service_accounts` that target /v1/organizations/workspaces/{workspace_id}/service_accounts/{service_account_id} are these:

- `retrieve(service_account_id, *, workspace_id)` sends a GET and returns a `ServiceAccountWorkspaceMember`.
- `update(service_account_id, *, workspace_id, **params)` sends a POST and returns a `ServiceAccountWorkspaceMember`.
- `remove(service_account_id, *, workspace_id)` sends a DELETE and returns a `ServiceAccountRemoveResponse`.

```python
# client is an Anthropic Python SDK client; params holds the request parameters
accounts = client.organization.workspaces.service_accounts
member = accounts.retrieve(service_account_id, workspace_id=workspace_id)
member = accounts.update(service_account_id, workspace_id=workspace_id, **params)
result = accounts.remove(service_account_id, workspace_id=workspace_id)
```